**A permission checklist with only one line**

Before launch, a developer at a brewery-inventory company writes down the access needed by the process that runs agent tools on the company's servers. The list has a single entry: permission to handle queued jobs.

On Claude Models on Google Cloud (Anthropic managed), that entry is the Google Cloud IAM permission `environments.processWork`, and the list is incomplete. It lets a self-hosted sandbox worker poll for, acknowledge, update, stop and send heartbeats for work items, but running a session takes more. Examples include these:

- `sessions.get` lets the worker read the session and its events.
- `sessions.update` lets it send tool results.
- `skills.get` lets it download the agent's skills.

These three are examples and not a full inventory. A predefined role settles the question: `roles/claude.user` and `roles/claude.admin` each include every permission a self-hosted sandbox worker needs. The developer grants `roles/claude.user` on the Google Cloud project.